**One `cmek_preserve` event matters to me. How do I show it's really in the log, and does that vouch for the rest of the feed?**

Verify an inclusion proof for it. In the Access Transparency transparency log (beta), an inclusion proof shows that a specific event is present at its position under a checkpoint, the signed statement of the log's size and root hash. Its reach ends there. The proof speaks for an event that you were served, and it does not by itself show that the Activity Feed listed every leaf (committed event) that the log holds. For the complete set, read the log's entry bundles directly, because they contain every leaf.